**Q: How do I call one of my Claude Code plugin's agents on purpose, and what's its name if I left `name` out of the file?**

A plugin agent, meaning a subagent defined by a Markdown file under `agents/`, is named `<plugin>:<name>`. The second part is taken from the `name` field in the file's frontmatter. When that field is absent, Claude Code uses the file name instead.

To invoke the agent explicitly, write `@agent-` followed by that full name. For an agent with `name: security-reviewer` in a plugin called `my-plugin`, the agent is `my-plugin:security-reviewer` and the user types:

```text
@agent-my-plugin:security-reviewer
```

A file saved as `agents/security-reviewer.md` with no `name` field would end up with the same name through the file-name fallback.